**Q: Event order after a streamed advisor call finishes?**

Three things happen with the advisor tool, a beta Messages API feature in which an executor model consults a higher-intelligence advisor model partway through a response.

The `advisor_tool_result` block arrives first, complete, inside one `content_block_start` event. No deltas are sent for it, so read the advice directly from that event instead of accumulating fragments. The executor's own output then resumes streaming. A `message_delta` event also follows, carrying an updated `usage.iterations` array that reflects the advisor's token counts. A streaming client that tracks spend should take the advisor's numbers from that array.